"Call to undefined method" fills the error log of a PHP library-catalogue assistant the morning after an upgrade. Its code creates an empty message object and chains the patron's question onto it, and an import job turns stored arrays into message objects for Claude.

The PHP SDK for Claude API version `2026-10-21` makes `MessageParam` a union of `UserMessageParam`, `AssistantMessageParam`, and `SystemMessageParam`. Two ways of building a message no longer exist on `MessageParam` itself: `MessageParam::fromArray()` and `(new MessageParam())->withContent()` both throw that error.

Both methods are available on the class for the role, so move the calls there. That class fills in `role` on its own.

```php
// Throws "Call to undefined method"
(new MessageParam())->withContent('Hello, Claude');

// Works
(new UserMessageParam())->withContent('Hello, Claude');
```

For the import job, call `fromArray()` on the role's class, such as `AssistantMessageParam::fromArray()` for an assistant turn.